The CodeRabbit platform, which uses Claude for code review, includes several workflow features described in Anthropic's case study. One-click fixes enable rapid decision-making and faster bug resolution. Ticketing integrations connect the platform with tools like Jira and Linear to improve workflow efficiency. For engineering leadership, CodeRabbit supplies analytics dashboards and customizable reports that support data-driven management.